# Design note: how the Reveal Tunnel Token endpoint handles a secret

The Claude Admin API includes a beta endpoint for reading the credential of an MCP tunnel. Reveal Tunnel Token, `POST /v1/organizations/tunnels/{tunnel_id}/reveal_token`, returns the connection token that the named tunnel currently uses. The endpoint is deprecated and will be removed after a migration window, so this note matters mainly to people who maintain integrations already built on it.

**The method is POST, although the call reads a value.** The choice keeps the connection token out of intermediary access logs.

**The value is fetched live.** Anthropic does not store the token. Each request to the endpoint retrieves the value at the moment of the call, so the response is never a saved copy held by Anthropic.

**Revealing is not rotating.** Rotation is the event that replaces a tunnel's token with a new one. Until it happens, every call returns the same token value, whether the endpoint is called twice or twenty times. A script that has lost its copy can ask again and receive the identical string, provided that no rotation took place in between.

**The token value has its own identifier.** The response carries an `id` field next to the token, for example `ttkn_bb97000eaec162831399ca9b6684a4fdf5be49ace5683057b017aab5c87e19e0`. This `id` identifies the current token value rather than the tunnel. It stays stable for as long as that value is current and changes when the token is rotated. An integration can therefore compare the `id` from two responses to learn whether a rotation happened, without comparing the secrets themselves.